**Getting Claude Desktop onto a Claude apps gateway**

*Our CLI users are on the gateway through `managed-settings.json`. How do I bring the Claude Desktop folks over? Same file?*

Claude Desktop has its own managed configuration, and connecting it takes two steps.

On the client, set the `bootstrapUrl` key in Claude Desktop's managed configuration to `<listen.public_url>/user/bootstrap`, where `listen.public_url` is the public URL in your `gateway.yaml`. With a `public_url` of `https://claude-gateway.internal.example.com`, the value is:

```
https://claude-gateway.internal.example.com/user/bootstrap
```

On the gateway, opt users in by adding a `desktop` key to their policy. If `managed-settings.json` also sets `allowedProviders`, Claude Desktop's Cowork and Code tab sessions have to match that list as well.